# Questions and Answers: Template Contents in `/legal-response`

These answers describe the `/legal-response` skill in Anthropic's Legal Productivity Plugin, which drafts templated replies and does not provide legal advice.

**How do the example templates mark variables?**
They use double braces, as in `{{matter_name}}`, `{{custodian_name}}`, `{{requester_name}}` and `{{response_deadline}}`. The example for a data subject request reads:

```
Subject: Your Data [Access/Deletion/Correction] Request - Reference {{request_id}}

Dear {{requester_name}},

We have received your request dated {{request_date}} to [access/delete/correct] your personal data under [applicable regulation].

[Acknowledgment / verification request / fulfillment details / denial basis]

We will respond substantively by {{response_deadline}}.

[Contact information]
[Rights information]
```

**Which key elements belong in a data subject request template?**
The skill names five. The template should cite the applicable regulation (GDPR, CCPA, etc.), give a specific timeline for response and set out identity verification requirements. It should also state the data subject's rights, including the right to complain to a supervisory authority, and provide contact information for follow-up.

**Which belong in a litigation hold template?**
There are six: the matter name and reference number, clear preservation obligations, the scope of preservation (date range, data types, systems, communication types), a prohibition on spoliation, a contact for questions and an acknowledgment requirement.

**How does the example hold notice word those obligations?**
It is headed "PRIVILEGED AND CONFIDENTIAL" and "ATTORNEY-CLIENT COMMUNICATION". It tells the custodian to preserve, effective immediately, all related documents and electronically stored information (ESI). It then says: "DO NOT delete, destroy, modify, or discard any potentially relevant materials." The custodian is asked to acknowledge receipt by `{{acknowledgment_deadline}}`.